An administrator fixing an organization's API key helper configuration for Claude Code can learn from the affected user which managed sources that machine has. The user gathers this by entering `/status` at the Claude Code prompt and copying the line labeled `Setting sources`, together with any `Skipped sources` or `Partly applied sources` line that is shown. This is the information to pass along when Claude Code displays `Your organization's settings need an update`.